**`tool_use` and `tool_result` blocks in the Claude API: who runs the tools**

A `tool_use` block is the part of a Claude API response in which Claude asks for a tool to be called. For client tools, meaning tools that the developer's application executes, the application runs each requested tool and replies with `tool_result` blocks, errors included. A developer can write this exchange by hand, which is the right choice when tool execution needs custom control. In other cases, the SDK's tool runner executes the tools and returns their results without hand-written handling.